**Starting a session that can use a customer's memory**

To give a new Claude Managed Agents (beta) session read and write access to a customer's saved notes, describe the memory store in a dictionary and hand it over at session creation. In the Python SDK, that dictionary goes into the `resources` argument of `client.beta.sessions.create`, next to the agent reference (ID and version) and the environment ID.

```python
memory_resource = {
    "type": "memory_store",
    "memory_store_id": store.id,
    "access": "read_write",
    "instructions": "Update it whenever you learn something new.",
}
session_one = client.beta.sessions.create(
    agent={"type": "agent", "id": agent.id, "version": agent.version},
    environment_id=environment.id,
    resources=[memory_resource],
)
```